Families at a military base use a relocation-help bot on Claude Haiku 4.5, with no web search. A mother types out the full directions panel from a children's fever reducer and asks which row fits her six-year-old. The developer needs to know whether the bot can help.

It can, under the medication dosing block for Claude Haiku 4.5, the `<medical_guidance>` section added to the system prompt. That block and the Claude Sonnet 4.6 one accept two sources for a child's dose: an official label copy found with web search, or a label the person shares. Both then set this limit:

```text
Unless that label is in this conversation, Claude doesn't state any amount, dose, dosing table, or typical range for a child, including numbers it remembers or works out from the child's weight.
```

Had she shared nothing, the block would send her to a pharmacist or the child's doctor. Copy the model's entire block exactly.